Drawing a tree view of who delegated to whom, the developer of a film-festival scheduling tool keeps a hand-maintained note of which conversation ID belongs to the lead agent. The note goes stale with each new run.

Claude Managed Agents (beta, header `managed-agents-2026-04-01`) already records this on each session thread. In a multiagent session, the primary thread is the one whose `parent_thread_id` is null. A thread with a non-null `parent_thread_id` is a child thread. In the Python SDK, null appears as `None`:

```python
for thread in client.beta.sessions.threads.list(session.id):
    role = "primary" if thread.parent_thread_id is None else "child"
    print(thread.id, role)
```

The REST equivalent of the list call is `GET /v1/sessions/{session_id}/threads`. The distinction also decides where live text previews appear. The session-level stream previews the primary thread, while a child's previews are available only on that child's own thread stream.